**A streamed response came back one block short**

A developer assembles streamed Claude API responses with custom parsing code and notices that stored turns lack thinking blocks for which no text arrived. On a model with preserved thinking, such as Claude Sonnet 5.5, those blocks matter, since the encrypted reasoning sits in their `signature`. When every empty-looking block disappears, Claude loses that reasoning. When just a few disappear, the thinking after the gap turns invalid. The same outcomes follow from any filter that skips blank-looking blocks. Using the SDK's stream helpers avoids the streaming case, because they keep a thinking block that got no text.